**I told my worker agents in their prompts to "ask the advisor when unsure," and told the coordinator to message it with `send_to_agent`. Is that how it works in Claude Managed Agents?**

Neither instruction can be followed. In a Managed Agents (beta) session, only the primary thread, where the coordinator runs, can consult the advisor. Roster agents, the workers a coordinator delegates to, cannot consult it, so remove that line from their prompts.

The advisor also isn't a roster agent. It is invisible to the coordinator's `list_agents` tool and unreachable via `send_to_agent`. It is a separate model, enabled through the `advisor` member of the `multiagent` block, that the primary thread consults mid-turn for strategic guidance such as planning or reviewing work before finishing.